An Enterprise administrator who looks for Outlook add-in activity in Enterprise audit logs will not find it, because those logs leave out Claude for Outlook. The sessions are instead covered by the Compliance API, a different feature from audit logs, provided that the Enterprise organization has enabled it. The Compliance Access Keys that the organization already uses work for these sessions, and there is nothing extra to configure.